Priya has a shell script that calls Claude with an Anthropic API key in an `Authorization: Bearer` header. Her employer is moving the work to Claude Platform on AWS and has handed her an AWS access key ID, a secret key and a session token. She needs to know where these three values go.

On Claude Platform on AWS, Anthropic's example for the beta Create a Message endpoint authenticates with AWS SigV4, which is AWS request signing. In curl, `--aws-sigv4` names the region and the service `aws-external-anthropic`, `--user` carries the key ID and secret joined by a colon, and the `x-amz-security-token` header carries the session token.

```bash
curl https://aws-external-anthropic.$AWS_REGION.api.aws/v1/messages \
    -H 'Content-Type: application/json' \
    -H 'anthropic-version: 2026-10-21' \
    --aws-sigv4 "aws:amz:$AWS_REGION:aws-external-anthropic" \
    --user "$AWS_ACCESS_KEY_ID:$AWS_SECRET_ACCESS_KEY" \
    -H "x-amz-security-token: $AWS_SESSION_TOKEN" \
    -H "anthropic-workspace-id: $ANTHROPIC_AWS_WORKSPACE_ID" \
    --max-time 600 \
    -d '{"max_tokens": 1024, "model": "claude-opus-5-5",
         "messages": [{"role": "user", "content": "Hello, world"}]}'
```